**Which Python version does the Claude Code security-guidance plugin need?**

*My machine has 3.8. Good enough?*

It meets the minimum but doesn't unlock everything. The security-guidance plugin, which has Claude review its own code changes for vulnerabilities, needs Python 3.7 or later available on your `PATH`. Two cases raise the requirement to Python 3.10 or later:

- The agentic commit review, which is the deeper review that reads surrounding code when Claude commits or pushes.
- All model-backed reviews, if Claude Code runs through a third-party provider such as Amazon Bedrock or Google Cloud's Agent Platform.

With 3.8 you therefore don't get the agentic version of the commit review. If you use one of those third-party providers, you need 3.10 or newer for any review that calls a model.